**Q: Which named types does the Claude API reference define for workspace rate limits?**

Anthropic's Claude API reference for workspace rate limits defines two objects, `WorkspaceRateLimitValue` and `WorkspaceRateLimitUpdateValue`, alongside the type `WorkspaceRateLimitType`.

`WorkspaceRateLimitType` is the rate limiter type, with values that include `fast_itpmca`, `fast_otpm`, `input_tokens_per_minute` and `input_tokens_per_minute_cache_aware`, among others. `WorkspaceRateLimitValue` (Workspace Rate Limit Value) and `WorkspaceRateLimitUpdateValue` (Workspace Rate Limit Update Value) are each defined as an `object`. These definitions appear in the reference together with two endpoints: List Workspace Rate Limits, which lists a workspace's rate limits, and Set Workspace Rate Limits, which sets or clears rate-limit overrides for one rate-limit group in a workspace.